A product manager at a furniture retailer wants to compare several ways of ordering the steps in a checkout flow before tomorrow's meeting. Colors and polish don't matter to him yet, and he'd like results fast.

Anthropic product designer Nate Parrott recommends wireframing first when fidelity doesn't matter. A wireframe is a rough outline of a design's structure without finished visuals. In his July 24, 2026 article on Claude Design, Anthropic's beta product for visual work with Claude, Parrott gives two reasons: asking for wireframes is much faster, and it keeps Claude focused on the higher-level structure of a design instead of the visuals. He calls it a great way to try many different ideas quickly. The manager should therefore say in his prompt that he wants wireframes of the flow, and compare the structures that come back.